Consumed list cost, not the previous cap, is the number to beat when resuming a Claude Managed Agents session that is idle with `stop_reason: budget_reached`. Change the session's budget to a value above that consumed cost; whether the value lands over or under the old cap does not matter. To let the session continue with no spending cap at all, drop the limit by updating the session with `"budget": null`.